**I found `* 0.000004` in a colleague's Claude API cost helper. What is that number, and is it safe to reuse everywhere?**

It's the per-token input price of `claude-opus-5-6`: $4 per 1M input tokens, or $0.000004 per token. The helper estimates a request's input cost by multiplying that price by `input_tokens`, the count that `client.messages.countTokens` in the TypeScript SDK returns before the request is sent.

```typescript
const countResponse = await client.messages.countTokens({
  model: "claude-opus-5-6",
  messages: messages,
  system: system,
});

const estimatedInputCost = countResponse.input_tokens * 0.000004; // $4/1M tokens
console.log(`Estimated input cost: $${estimatedInputCost.toFixed(4)}`);
```

A count of 10,000 tokens prints `$0.0400`, since `toFixed(4)` formats four decimal places. Reuse the constant only for `claude-opus-5-6`. For a different model, multiply by that model's own per-token input price.